A contractor has inherited an infrastructure repository from a publishing company. He is writing a report on the helpers each lead agent may call, and he notices that the entries seem to come in two shapes. He needs to know which fields to read for each shape.

The answer is in the schema of the `anthropic_beta_agents` data source in the Anthropic Terraform provider, which manages Claude Managed Agents resources as code. The list `items.multiagent.coordinator.agents` holds the agents a coordinator may spawn as session threads. Its nested schema has two read-only attributes, `advisor` and `agent`:

```text
items.multiagent.coordinator.agents.advisor.model   (String)
items.multiagent.coordinator.agents.agent.id        (String)
items.multiagent.coordinator.agents.agent.version   (Number)
```

For `advisor`, he reads `model`, which is the advisor model id. For `agent`, he reads both `id` and `version`, and his report should treat `version` as a number.